**Writing a P-384 proof record for HTTP login**

A line of the form `v=MCPv1; k=ecdsap384; p=<public key>` is what a domain serves when it authenticates to the official MCP Registry over HTTP with an ECDSA P-384 key. This key type works with LibreSSL, the default `openssl` on macOS. Generate an EC key on `secp384r1` into `key.pem`, extract its compressed public key as base64, and save the line to a file called `mcp-registry-auth`. The Registry remains in preview.

```bash
openssl genpkey -algorithm EC -pkeyopt ec_paramgen_curve:secp384r1 -out key.pem
PUBLIC_KEY="$(openssl ec -in key.pem -text -noout -conv_form compressed | grep -A4 "pub:" | tail -n +2 | tr -d ' :\n' | xxd -r -p | base64)"
echo "v=MCPv1; k=ecdsap384; p=${PUBLIC_KEY}" > mcp-registry-auth
```